**Newbie here. Halfway through a task, Claude Code popped up a dialog from one of my MCP servers asking me for information. Did I turn that on somehow?**

You didn't need to. What you saw is elicitation, the Model Context Protocol (MCP) feature that lets a server ask you for structured input in the middle of a task. A server uses it when it needs information that it has no way to obtain by itself. Claude Code shows an interactive dialog in the terminal, collects your response, and hands it back to the server.

These dialogs appear automatically whenever a server requests one, and nothing has to be configured on your side.